Reusing one function for both the first call and the retry is a simple way to keep the prompt, tools, and thinking blocks identical after a Claude refusal. In this Python excerpt, `send` wraps `client.beta.messages.create` with the `fallback-credit-2026-07-01` beta, and only the model and token differ:

```python
response = send("claude-opus-5-5", messages)
details = response.stop_details
if details and details.type == "refusal":
    token = details.fallback_credit_token
    response = send("claude-opus-4-8", messages, token)
```

Exact repetition of those three parts is a condition for redeeming fallback credit, the Messages API beta that discounts a retry on another model.